Leaving `prefix_mismatch_behavior` out of a Claude API request hands the outcome to a default, and that default differs by model and by surface. The field tells preserved thinking what to do when the system prompt, tools or earlier messages no longer match the record in a thinking block's signature. Unset, it can mean the check is only recorded and never applied. Integrations on preserved-thinking models, among them Claude Mythos 5.1 and Claude Haiku 5.5, should always send `"error"` or `"drop_block"` explicitly under the feature's header.